**Asking for a lighter or deeper review before a pull request is watched**

In Claude Code, the review of your change runs at `high` effort unless you ask for something else. You can go down to `medium` or `low`, or up to `xhigh` or `max`. Order matters if you pass more than one argument: in `/ship low +my-lint-bot`, the level comes before the bot's name. This choice is the effort level argument of `/ship`. It isn't available on `/steward`, the command that skips the review.